An `if env == "prod"` ladder sits at the top of a Python hotel-review digest service, choosing among hard-coded rule and account IDs before it connects to the Claude API. Every new environment adds a branch.

For Workload Identity Federation (short-lived tokens obtained from your identity provider's JWT), the recommended production pattern removes the ladder. Construct the Anthropic SDK client with no arguments, and it resolves credentials from environment variables or the active profile:

```python
from anthropic import Anthropic

client = Anthropic()
```

One container image then ships everywhere, and each environment injects its own values:

- `ANTHROPIC_FEDERATION_RULE_ID`
- `ANTHROPIC_ORGANIZATION_ID`
- `ANTHROPIC_SERVICE_ACCOUNT_ID`
- `ANTHROPIC_WORKSPACE_ID`
- `ANTHROPIC_IDENTITY_TOKEN_FILE`

`ANTHROPIC_API_KEY` ranks above these variables, so a forgotten key silently overrides federation. Unset it wherever the service runs.